An auction house drafts lot descriptions with Claude on Amazon Bedrock, and its code counts tokens to split very long appraiser notes. The client points at the `bedrock-mantle` endpoint. The developer wants Claude Sonnet 5.6 and wonders whether the new ID can simply be pasted in.

The Bedrock ID `global.anthropic.claude-sonnet-5-6` is for a different endpoint, `bedrock-runtime`, which is home to the `InvokeModel` and `Converse` APIs. The developer first looks at the list of models that `bedrock-mantle` supports. If Claude Sonnet 5.6 is absent from it, the application should call `bedrock-runtime` instead.

One check comes before that endpoint change: confirming support for each feature the application uses. For this codebase, token counting heads the list, since the note-splitting step depends on it.